A batch of Claude Sonnet 5.6 requests can finish without errors even though some items edited content ahead of a thinking block that they sent back. By default such an item reports no error, and the API may discard the thinking blocks that failed. For that reason, migration tests should use non-batch Messages API requests, where the default result is a "bound to a different conversation" 400 error from the prefix check.